**The hello-world sample plugin: file layout**

The `hello-world` plugin shown in `minimal-plugin.md`, an example from the plugin-structure skill of Anthropic's plugin-dev plugin, contains exactly two files. One is the manifest, the JSON file that names the plugin, stored at `.claude-plugin/plugin.json`. The other is a single command, stored at `commands/hello.md`. The full directory tree is:

```
hello-world/
├── .claude-plugin/
│   └── plugin.json
└── commands/
    └── hello.md
```